Work in Claude Code does not all have to happen inside one context window, the limited space that serves as Claude's working memory. A task can proceed alongside the main agent, at the same time, while using an entirely separate window for what it reads and runs. The feature with these two properties, parallel execution and fully independent context, is the subagent.